**Q: I believe OpenRush for Claude has tools for monitors and for exporting data, not only one-off lookups. Is that correct?**

That's correct, going by the tool names in the OpenRush listing on the Claude marketplace. Three tools are named for monitors: `create_monitor`, `list_monitors` and `get_monitor_history`. For exports, the list has `export_dataset`. It also includes `log_change` and `describe_capabilities`. These six belong to the 24 tools listed for OpenRush, a search engine optimization (SEO) and competitor analysis plugin that uses live search data. The listing names the tools but doesn't say what a monitor can watch or which formats an export uses.